**`artifact_type` field in Get Artifact Activity responses**

`artifact_type` is a string on each row returned by the Claude API endpoint `GET /v1/organizations/analytics/artifacts`. Its value is either a canonical artifact MIME type or the literal `other`. Examples of canonical types are `text/markdown`, `application/vnd.ant.react` and `image/svg+xml`. Artifacts created in Claude Code and in Cowork are reported with the type `text/html`.